A Slack workspace that stores `false` for whether Claude is on does not prevent one of its channels from turning Claude on under Claude Tag. Storing `true` on the channel switches Claude on there despite the workspace's value, and null removes the channel's stored value. In the Anthropic Terraform provider this switch is the Boolean `enabled`, inside `settings` on the `anthropic_beta_claude_tag_slack_channel` resource.

```terraform
resource "anthropic_beta_claude_tag_slack_channel" "example_beta_claude_tag_slack_channel" {
  slack = {
    channel_id   = "C0456EFGH"
    workspace_id = "T0123ABCD"
  }
  settings = {
    enabled = true
  }
}
```